Two friends building an indie video game need a title illustration, a trailer clip, background sound and a few three-dimensional props, and neither of them is an artist or a composer. They wonder whether one tool can produce all of these. fal Agent, the Claude-powered creative agent built on fal's generative media platform, lists generating creative assets as one of its abilities. As fal describes it on the Claude Marketplace, the agent creates images, videos, audio, and 3D content using leading generative models. That range matches the developers' list item for item: images for the illustration, video for the trailer, audio for the sound, and 3D content for the props, all requested from the same agent.